What share of an organization's Claude Code usage comes from remote sessions? The Claude Code Analytics API, which requires Admin API credentials, makes that calculable by marking every daily record as either remote or local. The marker is the boolean dimension `is_remote`, set to `true` for usage from remote Claude Code sessions and to `false` for usage from local ones. Summing a metric such as lines of code added over each group of records gives the two sides of the comparison.